**We already push a Claude Desktop MDM profile. Can it stay as it is when we move to the Enterprise Admin Console?**

That depends on what the profile sets. In an Enterprise Admin Console deployment, Anthropic hosts the Claude Desktop 3P configuration and the app downloads it after the user signs in. Any Claude Desktop MDM profile that remains on the devices should set only app-behavior keys and `forceLoginOrgUUID`. Review the profile before the first user signs in. If it contains nothing beyond those keys, it meets the requirement. If it sets anything else, follow Anthropic's guidance titled "Devices with a managed profile" and prepare those devices for migration before anyone signs in.